**Q: We keep user profiles through the Claude API, and I need to get one of our customers over to Anthropic's verification page. Is there an endpoint that gives me a link for that?**

Yes. The Claude API has a Create Action URL endpoint, which is a POST request scoped to a single user profile:

```
POST /v1/user_profiles/{user_profile_id}/action_urls
```

Put the ID of the profile in place of `{user_profile_id}`. The call creates a link, and that link sends the profile's end customer to the Verification Portal. The end customer is the person whom the profile represents, so the URL is created for that specific profile and is meant for that person to open.